**Checking one automated agent setup**

Priya inherited a nightly reporting agent from a teammate who changed teams. She has an ID beginning with `depl_` in a handover note and wants to see how that one setup is configured before she touches anything.

In the Claude API's Managed Agents beta, that setup is a deployment: an agent bound to its environment, credentials, initial events and an optional schedule. The Get Deployment endpoint retrieves a single deployment with `GET /v1/deployments/{deployment_id}`. Priya puts her ID in the path and sends the beta header:

```bash
curl https://api.anthropic.com/v1/deployments/$DEPLOYMENT_ID \
    -H 'anthropic-version: 2026-10-21' \
    -H 'anthropic-beta: managed-agents-2026-04-01' \
    -H "Authorization: Bearer $ANTHROPIC_API_KEY"
```

A successful call returns status 200 with that deployment as JSON, where she can read fields such as its name, status and schedule.